One user action in an app built on Managed Agents can produce two sorts of activity: calls that the app makes to the platform, and steps that the agent takes inside its session. OpenTelemetry observes these through separate mechanisms. The outgoing calls from your code become spans through Anthropic SDK tracing, which runs in your application. The session, along with the agent's work in it, falls to API tracing. A developer who wants visibility into both the calls and the agent's steps therefore looks to SDK tracing and API tracing together.